The messages cache is the last level of the Claude API's prompt cache hierarchy, after `tools` and `system`. Three changes that invalidate it are a new `tool_choice` value, a new `disable_parallel_tool_use` value, and a switch between images being present and absent. When a conversation has to vary `tool_choice` midway, consider putting the cache breakpoints ahead of the point where the variation happens.